**How can I tell whether content sits in the right file of my Agent Skill?**

*I split everything out of `SKILL.md` into reference files and I'm unsure whether I overdid it.*

Access patterns give you a good clue. Watch which bundled files Claude opens while it uses the Agent Skill on real tasks.

A file that Claude reads repeatedly is a candidate for promotion: consider whether its content should live in the main `SKILL.md`, the Skill's primary instruction file, instead of a separate file.

A file that Claude never accesses has two possible explanations. It might be unnecessary, or the main instructions might signal it poorly. Work out which applies before deleting it, since a needed file that is weakly signaled looks the same as a useless one.